The QuickBooks report traps file in Anthropic's Small Business plugin labels itself connector-specific. It records the real behaviour of one connector and calls itself a gotcha list, not a preference for or against QuickBooks, pointing to `connector-neutrality.md` on that point. On MYOB, NetSuite and Xero, the file says that the same discipline of reading the rows almost certainly applies, while adding that none of its content has been verified against those systems.